**Advisor model: inputs versus capabilities**

The advisor model, which the executor model consults through Claude's advisor tool (beta), reads more than it can act on. Its transcript holds your system prompt, the tool definitions, earlier turns, tool results and the text the executor has written so far in the current turn. Yet the advisor itself operates without tools and without context management, and it runs under a system prompt that Anthropic supplies.